**Q: Vector search and BM25 work in totally different ways under the hood. Won't putting them behind one class need a pile of adapter code?**

Not in the multi-search RAG (retrieval-augmented generation) pipeline from Claude Academy's "Claude with Amazon Bedrock" course. There, the Python classes `VectorIndex` (semantic search with embeddings) and `BM25Index` (lexical keyword search) have nearly identical APIs, even though their retrieval methods differ. Both expose the same two methods:

- `add_document()` adds a text chunk to the index.
- `search()` returns chunks along with their scores.

Since the two indexes are called the same way, wrapping them in a single `Retriever` class is straightforward. That class coordinates between the two approaches, using the same method names on whichever index it is talking to.